`.changelog/version` is the file a maintainer adds to set the next release's version where PRs add changelog entries, according to the anthropic-sdk-rust `CLAUDE.md`. It holds one line, a version higher than the current one, such as:

```
2.0.0
```

A PR that adds only that file needs no entry. Release automation writes the version, so nobody edits it by hand. If `.version-manifest.json` doesn't exist, automation writes `CHANGELOG.md` and the version files from commit subjects, and a manual edit is overwritten or conflicts with the release PR.